**I'm setting up Claude Code for my team. I added allow rules and a plugin marketplace to the repo's `.claude/settings.json`, yet a new hire still gets permission prompts and has no plugins. Did I break something?**

Probably not: your new hire may simply not have trusted the folder yet. Several parts of the shared project file stay inactive until each person trusts the folder: `permissions.allow` rules, `permissions.additionalDirectories`, `extraKnownMarketplaces`, and most values under `env`. Before that step, the teammate keeps seeing permission prompts, and plugins from a marketplace declared in the file don't reach them.

`deny` and `ask` rules are different. Claude Code applies them immediately, whether or not the folder has been trusted.